Iterating on a reduced set of cases is a legitimate response to a noisy eval, paired with a final confirmation on the complete set. The cases kept are the ones that tell apart the Claude API variants under comparison. In the cost ordering of remedies this one sits at the end, behind extra reps (repeat runs of each case), extra cases and a non-binary metric. It is known as trimming to discriminating cases with a full-set confirm.